# Judging whether generated code answers the request

A Python function can parse without errors and still not do what the prompt asked for. In an evaluation of code-generating prompts on the Claude API, the code grader covers format and valid syntax, so directness and accuracy need a different check. That check goes to the model grader, and the criterion it evaluates is called Task Following. A comprehensive evaluation comes from running both graders, one for the content of the response and one for its technical correctness.